How long should a developer keep adding content for a cluster of eval failures that will not budge? When tuning a Claude-powered app against a fixed eval with `/claude-api hillclimb`, the limit is three rounds, provided the content looked correct each time. Round four waits until the scoring rubric for that cluster has been read again. Any change made to it obliges a full re-grade and a measurement of how far the grades moved. This is the check for mid-run grader drift.